**Looking for my plugin's data folder under `~/.claude/plugins/data/`, but nothing is named `my-plugin@my-marketplace`. What's it called?**

Look for `my-plugin-my-marketplace`. In Claude Code, a plugin's persistent data directory, the one `${CLAUDE_PLUGIN_DATA}` points to, is `~/.claude/plugins/data/<id>/`, and `<id>` is a cleaned-up form of the plugin identifier. Letters, digits, `_` and `-` are kept, while any other character turns into `-`. The `@` is one of those other characters, so your full path is:

```
~/.claude/plugins/data/my-plugin-my-marketplace/
```

If that folder is missing too, note that the directory is created when it is first referenced. Within the plugin itself, write `${CLAUDE_PLUGIN_DATA}` instead of a fixed path.